# The path of ca.key through an MCP tunnel CA replacement on Helm

When an organization supplies both a certificate authority (CA) and its private key to a Claude Enterprise MCP tunnel, the key file moves through several places during a replacement. The procedure described here applies only to such installs, which on Helm set `caSecret`.

Before the new key exists, the operator prints and records the old CA's fingerprint. That record later identifies which CA to revoke.

The key is created in a new, empty directory:

```bash
(umask 077; openssl req -x509 -newkey ec -pkeyopt ec_paramgen_curve:secp384r1 \
  -pkeyopt ec_param_enc:named_curve -nodes -sha384 -days 1825 -keyout ca.key -out ca.crt \
  -config <(printf '%s\n' '[req]' prompt=no distinguished_name=dn x509_extensions=ca \
    '[dn]' 'CN=MCP Tunnel CA' '[ca]' basicConstraints=critical,CA:TRUE,pathlen:0 \
    keyUsage=critical,keyCertSign,cRLSign subjectKeyIdentifier=hash))
```

The result is a self-signed CA with an EC key on `secp384r1`, valid for 1825 days. With an Owner of the claude.ai organization, the operator adds this CA to the tunnel, and only then is a server certificate issued from it.

The key's second home is a Kubernetes Secret, created in each cluster under a name not used before (substitute it for `tunnel-ca`, and use the install's name if it isn't `mcp-tunnel`):

```bash
kubectl -n mcp-tunnel create secret generic tunnel-ca \
  --from-file=ca.crt --from-file=ca.key
```

The operator writes down the old name held in `certificates.caSecret` and then sets that value to the new name. Anyone able to read the namespace's Secrets can now read the key, as can anyone with read access to `data/` on a Docker Compose install. For this reason the CA serves this one tunnel, and the company CA stays out of the deployment.

After the certificate check passes and the proxy has restarted, the copy of `ca.key` in the creation directory moves to the organization's secrets manager.